**Does every direct EFS applicant need an enrollment link?**

**Q:** I'm automating outreach for customers who apply to Anthropic for Enterprise Frontier Safeguards (EFS). My plan is to generate an enrollment link for everyone the moment their profile exists. Sensible?

**A:** Adjust two things: timing and who gets one. Begin by sending the customer the "Apply from a vendor's link" instructions. Create the enrollment link for their Claude Platform user profile when they're ready, rather than as soon as the profile exists. Skip it when the customer tells you that they already linked the user profile for their internal use. If yours is a non-promptable offering, check which customers you can serve with EFS before you send any links.